Sofia, new to her team's infrastructure repository, is turning hard-coded values into variables. One line sets the region where an Anthropic workspace stores its data, and she asks whether it is worth making adjustable.

It isn't. In the Anthropic Terraform provider's `anthropic_beta_workspace` resource, `data_residency.workspace_geo` is the geographic region for workspace data storage. Its only available value is "us", and 'us' is also the default when the argument is omitted. The value can only be set when the resource is created and is immutable afterward, so a Terraform plan that changes it fails.

```terraform
data_residency = {
  workspace_geo = "us"
}
```

This storage region is separate from where inference runs. The other two `data_residency` arguments, `allowed_inference_geos` and `default_inference_geo`, control inference geography.